`LNK2019: unresolved external symbol` and `Cannot open file 'sdk.lib'` are linker errors in Zoom Meeting SDK for Windows projects. The Zoom plugin's checklist (in Anthropic's knowledge-work-plugins repository) fixes them in Visual Studio. Right-click the project, open Properties, and select All Configurations with platform x64. Under Linker → General → Additional Library Directories, add `$(SolutionDir)SDK\x64\lib`. Under Linker → Input → Additional Dependencies, add `sdk.lib`.